Marco is sketching a state machine for a voice-controlled radio that reads short Claude answers aloud. It talks to the Claude API over plain HTTP without an SDK, and he needs to know which signals come when, so that the "listening", "speaking" and "done" lights switch at the right moments.

Raw streaming from the Claude API uses Server-Sent Events, and a simple text response runs through six event types in this order:

1. `message_start`, once at the beginning, with message metadata.
2. `content_block_start`, when the text block begins.
3. `content_block_delta`, for each token or chunk of text.
4. `content_block_stop`, when the block finishes.
5. `message_delta`, containing `stop_reason` and usage.
6. `message_stop`, once at the end.

Marco can light "speaking" on the block's start and hold "done" until `message_stop`. Closing the connection at `content_block_stop` would be too early, because the stop reason and token usage follow it in `message_delta`.